**Two ways to tell a Claude browser tool where to act**

A click in the Claude Messages API's browser toolset can be aimed in two ways: at a point in the browser viewport, or at an element on the page identified by a reference. The point is expressed as a `BrowserCoordinateTarget` and the element as a `BrowserRefTarget`. Either one is valid wherever the API expects the union of the two, which is called `BrowserClickTarget`.

```
BrowserClickTarget = BrowserCoordinateTarget or BrowserRefTarget
```